**Key rotation policy for federation issuers**

A key rotation policy for a Workload Identity Federation issuer on Claude Platform should do two things. It publishes each new signing key in the JWKS (the issuer's public key set) at least 15 minutes before tokens are signed with it, and it keeps the replaced key listed until the tokens that key signed have expired. Managed identity providers typically handle this themselves. Confirm the policy if you run the issuer, for example a self-managed Kubernetes cluster, a SPIRE OIDC discovery provider, or an Okta custom authorization server with a configured rotation schedule.